**Checking what a plan includes**

Two account questions, what a plan includes and how much of it is in use, can be answered inside Claude for users of one marketplace plugin. The Claude marketplace listing for that plugin gives this ability alongside its traffic features, such as adding login and debugging requests, and says the plugin can tell users both things. The plugin is ngrok.